**The ending notice of a workflow run**

The ending notice tells the agent in a Claude Managed Agents session (beta) that one of its dynamic workflow runs has ended, and the agent takes a turn on it. The session usually remains `running` from the run's end through that turn. The order isn't guaranteed, though. An idle with `requires_action` or with `retries_exhausted` can arrive before the agent's turn. The notice can also be held, either by an interrupt or by the session's budget, so the turn may not directly follow the end of the run.